**`otlpEndpoint` in Claude Desktop on 3P**

`otlpEndpoint` ("OTLP endpoint") is a string managed-configuration key for Claude Desktop on 3P (third-party deployments), available since version 1.2581.0. It sets where OpenTelemetry logs and metrics are sent, and leaving it blank disables the export. Code sessions that run on an SSH host or in WSL send to this collector too. Their telemetry includes `process.owner`, the OS login name on the computer that runs the app, and also `enduser.id` unless `endUserAttribution` is off.